The Enterprise Admin Console has Claude Code settings that affect hooks in Claude Desktop on 3P. Hooks run at set points in a session, for example to log a prompt or block a tool call. In Claude Desktop 19.56994.0 or later, the console's Claude Code settings can add hooks to local Code sessions, or turn off the hooks of the organization's plugins in those sessions.